**We use Claude Desktop with our own inference provider. When Claude runs code on an attached spreadsheet in Chat, can that code get online?**

It can, but only to hosts you allow. In Chat in Claude Desktop on third-party (3P), Claude runs such code in the advanced file analysis sandbox, an isolated local VM. Commands there can reach the hosts in the `allowedEgressHosts` configuration list. When that list is unset or empty, no host is allowed, with one exception: a command-line tool that a plugin adds to the sandbox can still reach the hosts its plugin declares.

Sandbox network access requires Claude Desktop 2.42304.0 or later. By default, commands run without an approval prompt and can upload anything the sandbox can read to a listed host.